**Q: What log levels does `@anthropic-ai/sdk` for TypeScript have, and what's the default?**

The Anthropic TypeScript SDK has five levels, and the default is `'warn'`. From most verbose to least:

| Level | What it shows |
|---|---|
| `'debug'` | Debug messages, info, warnings and errors |
| `'info'` | Info messages, warnings and errors |
| `'warn'` | Warnings and errors (default) |
| `'error'` | Errors only |
| `'off'` | No log messages |

An unconfigured client therefore shows warnings and errors but hides info and debug messages. Choose another level with the `ANTHROPIC_LOG` environment variable or the `logLevel` client option:

```typescript
const client = new Anthropic({
  logLevel: "error"
});
```

Deprecation warnings are an exception, because they can appear at any level, including `'off'`.